AES-GCM tasks, Arg Parser command-line flags, the Argus runtime-security service, bare-metal binary launches, benchmarking, and BlueField-3 day-1 bring-up each have a matching skill in the Claude marketplace. In that order, the skills are named doca-aes-gcm, doca-argp, doca-argus, doca-bare-metal-deployment, doca-bench, and doca-bf3-deployment. All six appear among the skills included in one plugin, NVIDIA DOCA.